# Troubleshooting: a Claude Code channel seems silent

Channels are MCP server plugins, in research preview, that push Telegram, Discord or iMessage messages into an open Claude Code session. These entries cover the Telegram and Discord plugins.

## The bot sends no pairing code

Check how Claude Code was launched. Messages to the bot reach the session only after a restart with the `--channels` flag for that plugin. Exit, then use the matching command:

```bash
# Telegram
claude --channels plugin:telegram@claude-plugins-official

# Discord
claude --channels plugin:discord@claude-plugins-official
```

The restart has a second half. At the Claude Code prompt, reconnect the plugin's MCP server so that it starts with your bot token. For Telegram:

```
/mcp reconnect plugin:telegram:telegram
```

For Discord:

```
/mcp reconnect plugin:discord:discord
```

A successful start prints `Reconnected to plugin:telegram:telegram` or `Reconnected to plugin:discord:discord`. Message the bot again afterward.

## Claude's answer is missing from the terminal

This is expected. On a two-way channel, Claude reads the event and replies through that same channel. The terminal prints the inbound message, the tool call and a short confirmation like "sent", but it omits the reply text. Open Telegram or Discord to read what Claude wrote.

## Channels don't work in this environment

Compare your setup with the requirements:

- Authentication must be through claude.ai or a Console API key.
- Amazon Bedrock, Google Cloud's Agent Platform and Microsoft Foundry don't offer channels.
- A Team or Enterprise organization has to enable channels explicitly.
- Feature-flag fetching must remain on.